**The old key that doesn't carry over**

Devin's game studio has had a Claude Console account for a year. Last week the studio also subscribed to Claude through AWS Marketplace. Devin copied a key and workspace ID from the familiar account into his new Claude Code setup, and they didn't work.

The cause is how Claude Platform on AWS, the Anthropic-operated Claude API with AWS authentication and billing, is provisioned. Subscribing through AWS Marketplace creates a new Anthropic organization tied to the AWS account. That organization is separate from any organization the studio already has with Anthropic, and credentials don't transfer between the two.

Devin needs values from the AWS-linked organization, not from the pre-existing Claude Console account. He sets `ANTHROPIC_AWS_WORKSPACE_ID` to the ID of a workspace in that organization, and sets `ANTHROPIC_AWS_API_KEY` to a key generated in the AWS Console under **Claude Platform on AWS → API keys**.